**Recorded requests and traces after the HTTP layer changes**

Recording HTTP calls for tests, mocking them or tracing them often works by patching the `httpx` library. That matters when a Claude API project moves from `anthropic` 0.x to 1.x in Python, because the SDK's HTTP layer is now `httpx2`. Look for `vcrpy`, `respx` or `pytest-httpx` in the test setup, and for OpenTelemetry or Sentry in the instrumentation. Each of them that patches `httpx` must be covered by `httpx2.alias_httpx()`.

```python
import httpx2
httpx2.alias_httpx()  # top of the entry point
```